**Why two Android phones may handle Claude's actions differently**

Two people can give Claude the same request, such as drafting a message or creating a calendar event, and see somewhat different results on their phones. The Android version each phone runs and the company that made each device can both affect how some features work. This caveat applies to the features in Claude for Android that take action through the device's native and third-party apps.